Tomás builds internal tools for a chain of bakeries. He has defined an assistant and a container for it, but he cannot see how the pieces become a running job that reads last week's orders and answers a question.

In Claude Managed Agents, Anthropic's hosted agent runtime, an agent (model, system prompt and tools) plus an environment (container template) gives a session. His application attaches data to the session as resources, then drives it by sending events and reading back the event stream. In Python, with `dataset` being a file uploaded through the beta Files API:

```python
session = client.beta.sessions.create(
    environment_id=env.id,
    agent={"type": "agent", "id": agent.id, "version": agent.version},
    resources=[{"type": "file", "file_id": dataset.id,
                "mount_path": "/mnt/session/uploads/orders.csv"}],
    title="Weekly orders",
)
client.beta.sessions.events.send(session.id, events=[
    {"type": "user.message",
     "content": [{"type": "text",
                  "text": "Analyze /mnt/session/uploads/orders.csv."}]},
])
for ev in client.beta.sessions.events.stream(session.id):
    print(ev.type)
    if ev.type in ("session.status_idle", "session.status_terminated"):
        break
```